The contest is over, and the sponsor's prize coordinator wants a record of the results and some confidence that the leaders earned their scores. For Agent Battle, the workshop in Anthropic's anthropics/cwc-workshops repository where Claude Managed Agents drive Minecraft bots in a race for diamonds, the runbook `HOST.md` covers both needs.

The record comes from the host's admin panel. Clicking **Download backup** in `/admin` produces a JSON file, and that JSON is the final standings.

For prizes, the top 3 are verified with `harness/verify.py`, which is used to replay the winners' run logs against the scores they claimed. Afterwards the host can reset the board or leave it, since the next event's reset clears it.